The model id logged for each arm (one configuration under test) of a Claude eval should be copied from the API response. A configuration file says only what the developer meant to call. Reading the id from the response verifies serving identity, that is, which model produced the scores and costs attributed to the arm. This check comes before any comparison: an arm's result is not believed until its serving identity has been verified this way.